A portfolio analyst has a household whose investments are grouped into different categories than the firm's target mix uses, and she wants to see how far each one is off. The drift table in the drift-analysis template of the portfolio-rebalance-review skill, in Anthropic's Claude for Financial Advisors plugin, shows the gaps in this layout:

```
| Asset Class | Target % | Current % | Drift | $ Over/Under |
|---|---|---|---|---|
| | | | | |
```

Her category mismatch is handled above the table. Where the household's sleeves (portfolio segments) did not match the reference's one to one, one line explains how they were mapped. The reference is the policy, model or bands supplying the targets. On a run that was only a risk or scenario question, with no reference to drift against, the whole drift part of the report is omitted.